**Questions and answers: the server and API coverage of the Form.io plugin**

*What does the Form.io plugin in the Claude marketplace consist of?*
It is a bundle. One part is the Form.io MCP server. The other is a skill library whose coverage, as the listing describes it, extends to every endpoint in the Form.io API.

*Where does the MCP server run?*
Formio MCP, the server included with the plugin, runs on the computer of the person using it.

*Does the plugin help with the forms themselves?*
Yes. Alongside the endpoint coverage, it supplies form JSON schema guidance, intended for generating Form.io forms and resources and for editing them.

*Which skill serves as the API reference?*
That is formio-api, listed as a comprehensive Form.io API reference.

*What does "every endpoint" mean for formio-api?*
The measure is the Form.io API Postman collection: formio-api covers each endpoint found in it.

*How far do those endpoints range?*
They span four scopes. Two are administrative, namely platform admin and project admin. A third is the runtime/end-user scope, and the fourth is PDF. A question about a project admin endpoint and a question about a PDF endpoint therefore both fall within formio-api.